**Exact command for the Claude Code prompt check?**

*Someone mentioned a slash command that flags prompts written for old models. What do I type, and where?*

Start a Claude Code session and enter one command:

```text
$ claude
> /claude-api prompt-audit
```

`prompt-audit` is part of the Claude API skill, which ships with Claude Code. It reads two things in your project, the prompts and the request code that sends them, and reports whatever was written for a different model than the one you're targeting. Because the request code is in scope, settings left over from an older model show up alongside outdated wording. Run it against the model you use now and again after each model change.